**What do the two arguments to `Webhooks.Unwrap` need to be, and where does the secret go? I don't see a key parameter. (Go, Claude Managed Agents.)**

The arguments are the raw request body and the request headers. The key isn't passed in the call: the signature is checked using `ANTHROPIC_WEBHOOK_SIGNING_KEY`.

```go
event, err := client.Beta.Webhooks.Unwrap(rawBody, r.Header)
```

In this line `rawBody` is the body as it arrived, and `r.Header` holds the headers of the incoming request in your handler. That single Anthropic Go SDK call does two jobs. It verifies the webhook's signature and it parses the payload, so you write neither the verification nor the parsing yourself. You get back an event and an error. Check `err` before using `event`, then branch on `event.Data.Type`.